A developer running an invoice-processing agent for an accounting firm sees something odd in the logs: she sends an approval, and the very next event is an error. She assumed errors only arrived in the middle of the agent's work.

Her product uses Claude Managed Agents (beta, header `managed-agents-2026-04-01`) with async tools, where the agent makes tool calls through scripts. An `exhausted` error is a `session.error` event whose `retry_status` has the type `exhausted`. One that comes from outside a model request is the single kind of stop at which a message ends scripts on the primary thread. That same stop can also arrive while the server starts to run any thread again, which can be right after an answer or a message. Her client should keep reading events after each send, then check the next idle event's reason to learn how the thread settled.